**Q: Our support staff want a short list of the Zoom web join failures caused by the meeting itself, such as it not existing or not having started. What are they, and what do we tell people?**

The Zoom plugin, a Claude plugin in Anthropic's knowledge-work-plugins repository, lists these meeting errors for the Zoom Meeting SDK for Web:

- `3001` ERROR_NOT_EXIST and its alternate `3610` MEETING_NOT_EXIST_ALT: the meeting does not exist, so verify the meeting number.
- `3003` ERROR_NOT_HOST: the user is not the meeting host. Start the meeting with the host's ZAK token, a Zoom token used for authenticated joins.
- `3005` ANOTHER_MEETING_RUNNING: the user is already in another meeting and should leave it first.
- `3008` MEETING_NOT_START: wait for the host or use "join before host".
- `3009` BE_REMOVED: the user was removed, cannot rejoin and must contact the host.